# How the MCP Python SDK Turns a Function into a Tool Definition

An MCP server offers tools that Claude can call. Claude never sees the code that a tool runs. It reads the tool's name, description, and inputs, and from those alone it picks a tool and decides which values to pass. These three items make up the tool definition.

With the MCP Python SDK, each tool is a Python function decorated with `@mcp.tool()`. This is the top of a tool on a meeting-room booking server:

```python
@mcp.tool()
async def find_available_rooms(
    day: date, hour: int, people: int = 1
) -> dict[str, Any]:
    """Find rooms that are available for one hour and seat enough people."""
    ...
```

The SDK builds a definition from it, with these main parts:

```json
{
  "name": "find_available_rooms",
  "description": "Find rooms that are available for one hour and seat enough people.",
  "inputSchema": {
    "properties": {
      "day": {"format": "date", "type": "string"},
      "hour": {"type": "integer"},
      "people": {"default": 1, "type": "integer"}
    }
  }
}
```

The function's name supplies `name`. The docstring, meaning the text in triple quotes, supplies `description`. The inputs and their type hints supply `inputSchema`. A type hint, such as `int` in `hour: int`, states what kind of value an input takes. Here `date` turns into a string with the format `date`, `int` turns into `integer`, and the `= 1` on `people` appears as a default of 1.

This mapping tells a developer where to write each fact. Something true of the whole tool, such as the fact that it doesn't check room equipment, goes in the docstring. Something true of one input, such as `hour` using a 24-hour clock, goes in that input's type hint.